Updating an agent proxy rule, the kind of rule that governs a session's matching outbound requests, replaces all that the rule matches and does. The Claude Compliance API therefore reports the resulting host name patterns instead of listing additions and removals. They are written in lowercase, with ASCII encoding for internationalized names, in the `hosts` array of `ccr_agent_proxy_rule_updated`, returned by `GET /v1/compliance/activities`. One limit applies: the array stops at 100 entries, and the `hosts_truncated` boolean flags a configured set that exceeds the cap.